The spinner line `Thinking · tool calls: 3…` is Claude Code's own spinner with a count appended after its word. A mod, a plugin of event handlers called hooks, produces it by passing the event to `next` with a `suffix` added to its props:

```javascript
let calls = 0

export function register(on) {
  on('tool.call', async ($, e, next) => {
    calls += 1
    $.ui.invalidate('ui.render')
    return next(e)
  })

  on('ui.render', { component: 'Spinner' }, async ($, e, next) => {
    return next({ ...e, props: { ...e.props, suffix: ' · tool calls: ' + calls + '…' } })
  })
}
```

In this JavaScript file, the handler that fires on every spinner draw is the `ui.render` hook, limited by `{ component: 'Spinner' }`.